A developer at a logistics company has a homemade script that starts a container, calls a model in a loop, executes whatever commands come back, and guesses when the job is over. She wants to stop maintaining it.

Claude Managed Agents, a beta feature (beta header `managed-agents-2026-04-01`), covers those jobs. She creates a session, which is a running agent instance inside an environment, and sends it a user event such as a `user.message`. The service then does five things:

1. It provisions a sandbox, built according to the environment configuration.
2. It runs the agent loop, in which Claude determines which tools to use.
3. It runs those tools inside the sandbox.
4. It streams events to her application in real time.
5. It goes idle, emitting `session.status_idle` when the agent has nothing more to do.